Pull request linking in Claude Code's agent view (research preview) associates a background session with a pull request it works on. Version 2.1.205 widened it. A session began to be linked to a pull request that it edits, comments on, closes, or marks ready with `gh`, not only one it creates or checks out. A push began linking a pull request even when the local branch name doesn't match. A pull request whose creating command's output exceeded the inline limit was linked as well.